Some of Marta's teammates run Claude Code in the terminal and others use the Desktop app. Her mod, a Claude Code plugin written in JavaScript, draws in several places, and her drawing code needs to know what it's being asked to draw, in which app, and with what data.

All of this arrives on the event object `e` that the `ui.render` hook receives. Claude Code fires that event before it draws a render site, meaning a place where a mod can draw. Four fields answer her questions:

- `e.component` names the render site, such as `Pane` or `Spinner`.
- `e.surface` says which app is drawing.
- `e.props` holds the site's own data, such as `e.props.maxColumns` at the `BesidePrompt` site.
- `e.requestId`, for a pane, is the `id` the pane was opened with.

A pane opened with `$.ui.open({ id: 'hello-tabs' })` therefore reaches her hook with `e.requestId` equal to `'hello-tabs'`.